`permission_policy`, as a toolset default in Anthropic's beta Managed Agents API, is the default permission policy for the toolset's tools. It controls whether tool calls are auto-approved or require confirmation. The field is optional in `BetaManagedAgentsAgentToolsetDefaultConfigParams`, may be null, and otherwise takes one of three policy types: `BetaManagedAgentsAlwaysAllowPolicy`, `BetaManagedAgentsAlwaysAskPolicy` or `BetaManagedAgentsAutoPolicy`.

```
permission_policy: optional BetaManagedAgentsAlwaysAllowPolicy or BetaManagedAgentsAlwaysAskPolicy or BetaManagedAgentsAutoPolicy or null
```